**The step 7 routing check in rfq-to-quote**

The rfq-to-quote skill in Claude for Manufacturing checks each line's routing before running step 7, the design step that models the part. Three cases apply:

- A routing for the current revision exists: step 7 is skipped and the routing is the basis. A model is built only if the estimator asks for a cross-check, and the line still stops at Gate 3, the estimator's review.
- The only routing is for another revision: it is superseded, the line counts as having no routing, and the superseded routing is named so nobody prices from it.
- No routing exists: step 7 runs.